Listing threads after a workflow run (the server-side execution of an agent's program) has ended in Claude Managed Agents (beta) still returns the run's threads, though you never cleaned them up. The server archived each one, at the run's end or sooner if its result was returned or the run was done with it. Any that were running, or waiting on your client, were stopped first. The status they show in the list is `terminated`.